Priya manages a team of eight engineers building a logistics app. Pull requests (PRs) sit for days until someone has time to read every line, and the care a change gets depends on how busy the reviewer is that week.

Anthropic's AI-native SDLC playbook addresses this by putting Claude on both sides of review. Claude reviews incoming PRs against the organization's policies, and it addresses review comments on the PRs it opened itself. The review runs through the managed Code Review service or through the claude-code-action in the team's own CI.

Every PR gets an identical set of review passes, with findings ranked by severity. Priya's engineers then move their attention up a level, to two judgments: whether the change does what the plan intended, and whether the risk is acceptable. A code owner's approval is still required by branch protection.